The task budgets feature, which gives Claude an advisory token allowance for a full agentic loop, has beta status, and a request that uses it must carry the beta header `task-budgets-2026-03-13`. It is offered in beta on the Claude API, on Claude Platform on AWS, on Claude Models on Google Cloud in both the Anthropic managed and Google managed forms, and on Microsoft Foundry.